**Q: I inherited a project that still targets Claude Sonnet 3.7. The Claude Sonnet 5.6 migration guide doesn't list it as a starting model. Do I have no path?**

You do have one: follow the steps for Claude Sonnet 4. Those steps also cover earlier Sonnet models, such as Claude Sonnet 3.7. In the Claude Sonnet 5.6 migration guide, select Claude Sonnet 4 under **Migrating from** for any Sonnet model that came before Claude Sonnet 4.

On that path for Messages API code, the main change is that Claude Sonnet 5.6 always has thinking on, even when a request doesn't ask for it. Thinking budgets, sampling parameters, prefill (ending the conversation with a prefilled assistant turn), and forced tool use all return errors on Claude Sonnet 5.6. On the Claude API, the new ID is `claude-sonnet-5-6`.